**Q: Search results are eating my context window. Do I have to write my own layer to trim what Claude's web search brings back?**

The Claude API has a feature for this, called dynamic filtering. Since February 17, 2026, both the web search tool and the web fetch tool support it. Dynamic filtering uses code execution to filter the results before they reach the context window, so material that gets filtered out does not take up space there. The benefits are better performance and reduced token cost.

The code execution involved fits a pricing rule from the same date: code execution on the Claude API is free when it is used with web search or web fetch.